**Libraries needed beyond the MCP Kotlin SDK**

The Kotlin weather server in the Model Context Protocol (MCP) tutorial calls the National Weather Service API over HTTP and parses JSON replies, so its build lists more than the MCP Kotlin SDK. Four further dependencies appear in `build.gradle.kts`. Three come from Ktor 3.2.3: `io.ktor:ktor-client-cio`, `io.ktor:ktor-client-content-negotiation` and `io.ktor:ktor-serialization-kotlinx-json`. The fourth, at version 2.0.17, is `org.slf4j:slf4j-simple`.